Spending less per support ticket while resolving the same share correctly was the outcome for one Sonnet upgrade that Anthropic tested in early August 2026. System prompts carrying habits from Claude Sonnet 4.6 were cleaned up for Claude Sonnet 5, and each ticket became 14% cheaper. Any movement in accuracy was too small to distinguish from noise, which means a team planning this migration has evidence for a saving but none for better answers. That cleanup of legacy patterns is what Anthropic calls a prompt audit.